If an administrator lists a marketplace for plugin install suggestions in Claude Code and nothing surfaces, there are two requirements to check. Is the marketplace registered on that machine? And do those managed settings also declare the source of the registration, through `strictKnownMarketplaces` or through the marketplace's own entry in `extraKnownMarketplaces`? A name that fails either check has no effect in `pluginSuggestionMarketplaces`, the managed-only key holding the list. For the official marketplace the declaration is optional, but registration on the machine is still required.